Claude chat serves as a troubleshooting aid for the technical support team at Mid-Ohio Food Collective, the Ohio food bank that builds the FreshTrak pantry platform. When something unusual breaks, support staff ask Claude to look through the FreshTrak codebase for the likely cause. Anthropic's case study of the organization says the practice gets the team to the origin of an issue faster.